**I can't find `source` or `org_limit` anywhere in the response from `/v1/organizations/rate_limits`. Did I miss a parameter?**

You're on the wrong endpoint for those fields. On the organization endpoint of Claude's Rate Limits API, each limit is a plain pair:

```json
{ "type": "input_tokens_per_minute", "value": 10000000 }
```

The extra fields belong to `/v1/organizations/workspaces/{workspace_id}/rate_limits`, whose default response lists a workspace's overrides:

```json
{
  "type": "input_tokens_per_minute",
  "value": 500000,
  "org_limit": 10000000,
  "source": { "type": "workspace" }
}
```

There, `source` says where `value` comes from, and it is always `{"type": "workspace"}` in the default response. `org_limit` is the organization's value for the same limiter. It is `null` when the organization has no configured limit for that limiter type, so handle that case before doing arithmetic on it.